**Q: Since we upgraded self-hosted Claude Managed Agents from 0.17.0, our UI sometimes goes quiet in the middle of a turn. Nothing is thrown on the client. We sign in with SSO. What's going on?**

Check whether the token had just expired. In releases after 0.17.0, an event stream is closed 1 minute after the single sign-on (SSO) token expires. Your client receives no error when that happens, and the turn itself carries on, so events can occur that the client never sees on that stream.

Make the client handle the close in two steps: reconnect using a fresh token, then list the session's past events to recover whatever it missed during the gap.